The canonical model ID of a Claude release from the 4.6 generation or later is its dateless ID. For Claude Opus 4.8 that ID is `claude-opus-4-8`. It maps to a single, fixed model snapshot and is not an alias for some other, longer identifier. Older models signal their snapshot with a date, as `claude-haiku-4-5-20251001` does, but a dateless ID from the 4.6 generation onward is pinned just as it is written.